**Q: I've always figured I should just ask Claude for the financial numbers and keep the reason I want them to myself. Does explaining my purpose change anything?**

It does. When you prompt Claude for financial analysis, state your end goal upfront, because that lets Claude suggest appropriate approaches for reaching it. A bare data request gives Claude nothing to base such suggestions on. For example, you might open with "My goal is to compare the operational efficiency of Tesla (TSLA), Ford (F), and GM" before asking for any figures. With the objective stated at the start, Claude can propose ways to go about that comparison.